Taking Claude Managed Agents (beta) sandboxes off a Kubernetes cluster begins with the dispatcher and the sandboxes, not with Helm. Stop the dispatcher and delete the sandboxes in the sequence laid out under Removal in the `cma-sandboxes` install guide. Skipping those steps leaves session sandboxes alive on the cluster after their network policies are gone, which is the result of running `helm uninstall` alone.